Tomás leads a Model Context Protocol (MCP) Working Group, a group that produces specification proposals, implementations and code. He tracks who belongs in a private spreadsheet, the group's written material is months out of date, and nearly everyone who attends works at his own company.

All three habits fall short of SEP-2149 (MCP Group Governance and Charter Template, Final, created 2025-01-15). It makes every Lead, including Interest Group Facilitators, responsible for maintaining the group's documentation. The members list and the matching access list belong in the repository at https://github.com/modelcontextprotocol/access. Leads are also expected to proactively recruit and retain a broad, representative membership across organizations and perspectives.

Tomás therefore moves his roster into that repository, brings the documentation up to date, and starts inviting contributors from other organizations instead of waiting for them to turn up.